`deletion_protection` is on by default in the Anthropic Terraform provider (beta), which makes `terraform destroy` stop with an error until protection is turned off. Removing an environment and an agent takes two steps. First, add this line to both the `anthropic_beta_environment` and `anthropic_beta_agent` blocks, and run `terraform apply`:

```hcl
deletion_protection = false
```

Second, run `terraform destroy`.